**Telling Claude which qualities to copy**

Sample replies have many qualities, so a prompt on Claude Platform should say which ones Claude is meant to reproduce. Suppose the samples are short review replies written by a coffee roaster named Sam, and you want new drafts to sound like Sam and be about as long. One instruction covers that:

```text
Match Sam's voice and length.
```

This is the line that tells Claude what to match, and it belongs in the prompt along with the examples themselves.